To keep `~/.git-credentials`, `~/.kube`, and the `GITHUB_TOKEN` variable away from Claude Code's sandboxed shell commands, mark each with `"mode": "deny"`. Files and folders are identified by `path` in a `files` list, and environment variables by `name` in an `envVars` list. If Claude's Read tool should be shut out of those files too, add a `Read` deny rule alongside. Both lists sit inside `sandbox.credentials` in `~/.claude/settings.json`:

```json
{"sandbox": {"credentials": {
  "files": [{"path": "~/.git-credentials", "mode": "deny"}, {"path": "~/.kube", "mode": "deny"}],
  "envVars": [{"name": "GITHUB_TOKEN", "mode": "deny"}]
}}}
```